Step 3 (Extract Key Metrics) of the earnings-analysis skill's workflow, in Anthropic's financial-services repository, has Claude create a structured summary from a template. The upper table sets reported results against the firm's own estimate and consensus, with a Beat/(Miss) column, for six lines. Below it, key business metrics carry a year-over-year (YoY) change.

```
REPORTED RESULTS vs. ESTIMATES:
─────────────────────────────────────────────────
                    Reported    Our Est    Consensus    Beat/(Miss)
Revenue             $X,XXX      $X,XXX     $X,XXX       $XX (X%)
Gross Margin        XX.X%       XX.X%      XX.X%        XXbps
EBITDA              $XXX        $XXX       $XXX         $XX (X%)
Operating Profit    $XXX        $XXX       $XXX         $XX (X%)
EPS (Adjusted)      $X.XX       $X.XX      $X.XX        $X.XX
EPS (GAAP)          $X.XX       $X.XX      $X.XX        $X.XX

KEY BUSINESS METRICS:
─────────────────────────────────────────────────
[Metric 1]          XXX         XXX        XXX          +X% YoY
[Metric 2]          XXX         XXX        XXX          +X% YoY
[Metric 3]          XXX         XXX        XXX          +X% YoY
```